Legal intake is covered by four tools in one Claude marketplace plugin for contracts. The plural `get_legal_intakes` and the singular `get_legal_intake_by_id` form the pair with the `get_` prefix, while `create_legal_intake` and `delete_legal_intake` complete the set. The plugin that provides all four is SpotDraft, whose listing says Claude can query legal intake requests and tasks.